The backend of a coworking-space membership site has four hand-written Python steps around every Claude call: convert a Pydantic class into a schema, attach it to the request, check the reply, and rebuild the object. Its maintainer is tired of keeping them in sync.

The Anthropic Python SDK does all four when a Pydantic model goes to `client.messages.parse()` as `output_format`. It transforms the model's schema, sends the result as `output_config.format` (the request field for JSON outputs), validates Claude's response, and returns the parsed model in `parsed_output`.

```python
class ContactInfo(BaseModel):
    name: str
    email: str
    plan_interest: str
    demo_requested: bool

response = client.messages.parse(
    model="claude-opus-5-6",
    max_tokens=1024,
    messages=messages,
    output_format=ContactInfo,
)
print(response.parsed_output)
```

When `messages` holds John Smith's email asking for an Enterprise demo, the printed value looks like this:

```text
name='John Smith' email='john@example.com' plan_interest='Enterprise' demo_requested=True
```